**Q: If I leave the effort setting out, what does my agent get? And will a later update that doesn't mention it reset my earlier choice?**

The result depends on whether you are creating or updating. In the Claude API's Managed Agents beta, `effort` is the field of the agent's `model` configuration object that sets how hard Claude works on each inference call. When you create an agent with `POST /v1/agents` and omit `effort`, it resolves to the default for the model you chose, since the default is per model.

An update that omits `effort` leaves the stored value unchanged, so an agent created with `"high"` stays at `"high"`. The neighboring `inference_geo` field (the inference region) behaves differently: omitting it on update clears it.